A manufacturer's integration developer is connecting its ERP system to Claude Enterprise so that claude.ai projects carry plant cost codes. The ERP sends hand-built HTTP requests, while her test scripts use an Anthropic SDK installed some time ago. She wants to know what each path needs.

Project tags, the labels that let reports group Claude Enterprise usage and cost, are in beta. Every request to the project tag endpoints must send the value `ce-project-tags-2026-10-09` in the beta header. For the ERP's hand-built requests, she has to include it herself, on each call.

The SDK and the `ant` CLI send that beta value automatically, so her test scripts need no header code. They do need the latest version of the SDK, or of the `ant` CLI if she uses that, so she should update the older installation first.